**Q: To have Brand Voice search Google Drive and Slack, I need to install an MCP connector for each of them, right?**

No. For Tribe AI's Brand Voice plugin for Claude Cowork, Google Drive and Slack are native Claude integrations that need no MCP connector. They are available as tools once you connect them in Claude Desktop or Cowork. Separately, the plugin uses Notion AI Search as its federated discovery engine, meaning that a single search reaches across other connected platforms. According to the plugin's README, one API searches 8+ platforms via connected sources. Notion itself is one of the plugin's MCP connectors, at `https://mcp.notion.com/mcp`.